A backend developer has a demo agent cluster working with two sample tokens and now wants employees to get in through the company's existing login system. He needs to find where those tokens are defined and what to replace.

In the Kubernetes tier of the Claude Agent SDK hosting cookbook (anthropics/claude-cookbooks), the gateway learns a caller's tenant, the party that owns a session, from a tenant map. That map is a static string kept in the `gateway-tenants` secret, in this format:

```
token:tenant,token:tenant
```

The function that authenticates callers is `authenticate()` in `gateway/main.py`, and it is a stub. The cookbook says to swap it for an identity provider (IdP) so that the tenant is derived from a real credential instead of a fixed token list. For the developer, `gateway/main.py` is the file to change.